**Can I resend immediately in a tight loop until it sticks?**

*The Claude Platform Plugins API keeps throwing `5xx` on my upload. My check finds nothing stored each time, so I fire again right away, forever. Fine?*

Change two things. Wait with backoff between uploads, and set a stopping limit, which you choose yourself. When the loop reaches that limit, stop uploading and contact support with the `request_id`, so log that value from failed responses. An unbounded loop is costly here because any repeated upload can store the same files again, and a single version cannot be deleted. Remember too that the SDK retries by default and one call can send the upload up to three times, unless `max_retries` is `0` on the uploading client.